**Translating Python's types into TypeScript: lessons from the toml encoder**

In Python, a dictionary of the form `{type: fn}` can choose a function by a value's type, and a subclass can change behavior by altering entries in that table. The toml 0.10.2 encoder has subclass contracts of this kind, and the run1-toml difference report in Anthropic's code-migration-kit-with-claude-code repository proposed rules for carrying such tables into TypeScript. The report came from the kit's first dogfood run and compared a rulebook-based translation (A) with a scratch baseline (B).

Amendment 5 proposed that such dispatch dicts become a `Map<string|Function, fn>`. Keys would be `_py_type` tags for the built-in kinds, plus constructor references for classes:

```ts
'str' | 'bool' | 'int' | 'float' | 'list'
```

Under the proposal `_py_type` becomes a shared helper with its own specification. The report noted that the numpy and CommentValue subclass contracts, which mutate the table, depend on this mapping.

The rulebook maps both Python ints and floats to `number`, so the port needs a test to tell them apart. Amendment 4 proposed codifying `Number.isInteger` for that dispatch and ruled out `isSafeInteger`. It also asked that the known loss, integral floats rendering without `.0`, be declared as accepted, letting the parity harness normalize it so that translators would not each run into it anew.

A third group of Python types has no TypeScript analog. For Decimal, numpy scalars and pathlib, Amendment 9 proposed a scope row assigning each one an explicit disposition: drop it while keeping a shim class, or offer a typed extension point. The absence of that row accounted for three of the nine SILENCE markers, the notes A left wherever the rulebook gave no answer.